**Where's the delete button for a Linked billing app?**

The Claude Console has two places to delete a Linked billing app (Claude Platform OAuth, beta). The first is on the app's own page:

1. Open the **Settings** tab, and either save or discard any edits you haven't saved yet.
2. Find **Danger zone**, click **Delete app**, and confirm by clicking **Delete app** again.

The second is the OAuth apps page at `https://platform.claude.com/customers/oauth-apps`, where the app's row menu includes **Delete**. Deletion can't be reversed and it unlinks all of the app's customers, so warn them before you click.